**Read-only means low stakes, doesn't it?** *I was going to treat our Claude Enterprise key with `read:org_audit` as the harmless one, since it can't modify anything.*

Read-only describes what the scope can change, which is nothing, but it says little about what the scope can see. In an organization where the Compliance API is enabled, an Enterprise Admin API key with `read:org_audit` reads members' content: their chats, files, projects, artifacts, and session transcripts. That follows from the scope covering every read endpoint of the Compliance API. So judge the key by its read access to members' work rather than by its lack of write access. The scope is meant for security audits, and only the primary owner can create a key that holds it.